Last quarter a vendor agreement rolled over for another term because nobody on a contracts manager's team noticed the last day to cancel. She wants advance warning of such dates.

Anthropic's anthropics/claude-for-legal repository includes `renewal-watcher`, a Claude Managed Agent template that matches the commercial-legal plugin. It watches a contract repository (Ironclad) for renewal and cancel-by deadlines. The steering event, the message that directs the agent, sets a window of days and asks for departures from the playbook:

```
Scan renewals <X>–<Y> days out, flag playbook deviations
```

Its leaf workers, the subagents that do the steps, are repo-reader, deadline-calculator and alert-writer, and only alert-writer holds `Write`. Her platform team must adapt the template to the company's contract repository and notification routing, since it will not work out of the box.